**I always assumed effort only controlled how long the model reasons. Can it really change how often Claude Sonnet 5 uses tools?**

It can. The effort parameter on the Claude API trades intelligence against token spend, and on Claude Sonnet 5 it also acts as a lever on tool usage. In agentic search and coding, the `high` and `xhigh` levels show substantially more tool use. If your research or coding agent runs at `low` or `medium` and seems reluctant to search or call its tools, moving to `high` or `xhigh` is a change worth testing. Claude Sonnet 5 defaults to `high`, so check whether your code lowered the level at some point to save cost or latency.